**Where the Claude Tag Configure page is hosted and who can edit it**

The Configure page, which sets how Claude behaves in a given Slack channel, lives on claude.ai even though you open it from Slack. Editing it requires being signed in to your Claude organization. An admin can also restrict editing, and in that case channel members see the page as read-only.